An emoji such as 📁 counts as two columns when you measure the width of a Claude Code status line, the bar that shows your script's output at the bottom of the interface. The measurement matters because a line should be at least four columns narrower than the terminal to avoid being cut off with `…`.